Reviewing traces from a bakery's wholesale-order assistant, an engineer sees one 500 from the Claude API that the SDK never repeated, although other 500s were tried again. It looks like a bug in the retry logic.

The response headers can explain it. When a response carries `x-should-retry`, whose value is `true` or `false`, the Claude SDK obeys it whatever the status. A 500 with `x-should-retry: false` is therefore not repeated, and the app's own code should not retry it either.

Only when that header is absent does the default rule apply: the SDK retries connection errors, timeouts, and the statuses 408, 409, 429, and 500 and above. One language differs. The Go SDK retries some create methods in fewer cases, so a Go service may show fewer attempts than this rule suggests.